A separate Google Cloud project is the unit of isolation for untrusted self-hosted workloads in Claude Managed Agents (beta) on Claude Models on Google Cloud (Anthropic managed). Give each untrusted workload its own project. Separate workspaces in a single project are not a substitute, because the worker's IAM role applies to every workspace in the project it belongs to.